Owners and Primary Owners issue the tokens for MCP tunnels in Claude Enterprise. Working in claude.ai, they create connect tokens and setup tokens and choose a lifetime for each: 90, 180, or 365 days for a connect token, 1 or 7 days for a setup token. A token is bound to a single tunnel. One tunnel can hold at most 20 connect tokens and at most 20 setup tokens, and a token counts until someone revokes it.